**A teammate just messaged me "our Zoom API thing is broken" with zero detail. I'm new to this. What should I find out about their setup before guessing?**

The rest-api skill of the partner-built Zoom plugin, in Anthropic's knowledge-work-plugins repository, has a checklist of fast routing questions to ask first. Three of them describe the setup:

- **App type:** is it Server-to-Server OAuth, or User OAuth with authorization_code / PKCE?
- **Target endpoints:** meetings, webinars, recordings, users, reports or team chat?
- **Acting identity:** is the integration account-level automation, or does it perform per-user actions?

The same list also asks for the exact error and for the scopes currently on the token.